**Hi! We call Claude Fable 5.2 directly and also through Google Cloud. How do I switch on fast mode, and do I need different code for each?**

The setting is the same. Add `speed: "fast"` to your Messages API request on any of these three:

- the Claude API
- Claude Models on Google Cloud (Anthropic managed)
- Claude Models on Google Cloud (Google managed)

Pricing needs a separate look. On the Claude API, fast mode for Claude Fable 5.2 costs $16 USD per million input tokens and $80 USD per million output tokens. On the Google managed option, Google Cloud sets the prices, so take your cost figures from there. Claude in Microsoft Foundry enables fast mode differently, through a separate model ID.